**Two routine-looking steps to audit**

A cleanup function that discards thinking blocks with empty text looks harmless, and so does a loader that reconstructs a stored conversation before resuming it. Both deserve review in an application calling Claude Fable 5.1 or any other model with preserved thinking, because both can make a request fail even when the system prompt and tool list were never deliberately edited. The two problems have separate fixes. What they trip is the prefix check, Claude Platform's test of returned thinking blocks against the `system`, `tools`, and messages that preceded them.